No list of tool names is needed when every tool on a remote Model Context Protocol (MCP) server should be available with default settings. Tools are enabled unless configured otherwise, so a Claude Messages API request using the beta MCP connector can skip both set-level and per-tool configuration. What remains in `tools` is the smallest possible `mcp_toolset`, which only points at a server defined in `mcp_servers`:

```json
{
  "type": "mcp_toolset",
  "mcp_server_name": "google-calendar-mcp"
}
```